Five cost-saving ideas are ready for a houseplant-care app that writes watering and light advice through the Claude API. The developer also has an eval, a set of scored test cases for those calls, and wonders how to learn which ideas actually pay off.

Once a project has an eval, the cost levers become a hillclimb. The developer makes one change, runs it against the eval, reads cost per completed task together with quality, and then keeps or reverts it. Only after that decision does the next change begin. Shipping all five together would hide which one saved money and which one hurt the advice.

The claude-api skill's `cost-optimize` workflow does this in Step 3. Anthropic's published savings are directional, and this validation loop is what makes a number true for the plant app. The eval validates only the traffic class that it covers.